An in-house lawyer with a long launch calendar does not want to draft a full privacy assessment for a feature that may not need one. She wonders which tool to reach for first. In the privacy-legal plugin from Anthropic's anthropics/claude-for-legal repository, the use-case-triage skill comes before PIA (privacy impact assessment) generation and is faster than it. Triage does not write the assessment. Its job is to decide whether one is needed and on what terms, while the separate PIA generation skill does the deep work. So she starts with `/privacy-legal:use-case-triage` and a description of the feature. When triage finds that an assessment is required, it offers to continue into PIA generation, which lets her move from the decision to the drafting.